**IAM role removal: what it stops and what it leaves**

IAM roles give Anthropic its access to a customer-owned Amazon S3 bucket under Enterprise Frontier Safeguards (EFS, beta), and removing them ends that access. Use the tool that created the roles; with your own tooling, simply delete that bucket's roles. Sealed Safety Data remains in the bucket until you delete it yourself. If the bucket holds Transcripts and Safety Cases, its lifecycle rules go on expiring those files until you change the rules. Do this last, after the bucket's External Storage record is deleted.